Bracket notation is how a query string passes filter values to Claude's Usage and Cost Analytics API (beta): write the filter name with `[]` and repeat it once per value, up to 100 values per filter. Values of the same filter are joined with OR, and separate filters are joined with AND.

```text
models[]=claude-opus-5-6&models[]=claude-sonnet-5&api_key_ids[]=apikey_01Rj2N8SVvo6BePZj99NhmiT
```

For a Claude Console organization, this matches usage of either model, provided that the given API key authenticated the request.